`gateway.access` is the logger name under which the Claude Tag gateway sample (anthropics/claude-tag-wif-gateway-sample) writes its authorization log. Each authorization decision produces one JSON line on standard error through Python's `logging` module. Accepted requests log at INFO with the verified subject and principal, and rejections log at WARNING with a reason. The token is never written. If the process already configures logging, the gateway adds no handler of its own, and its lines pass through the existing handlers with `gateway.access` set to INFO.